**Resource access shared by `developer` and `user`**

`developer` and `user` grant the same resource access on a self-hosted Claude Managed Agents server with single sign-on. For agents, skills, sessions, vaults, and memory stores, a caller with either role sees and changes only what that caller created. For environments, the caller can list them, read them, and run sessions in them. Wider access belongs to `admin` and the server API key, which see and change everything and which create, change, and delete environments and create their keys.